# One session, start to finish, in the openshell-policy reference

The `managed-agents/self-hosted-sandboxes/openshell-policy` directory of anthropics/claude-quickstarts runs each Claude Managed Agents session's tools in an NVIDIA OpenShell sandbox. A profile is a kind of agent, and its ceiling is a signed file stating the most network access that kind may ever hold.

1. **The session is queued.** The Claude Managed Agents API, at Anthropic, handles agents, sessions and the agent loop. It never runs agent code.
2. **The poller claims it.** On the sandbox host, `start.sh` runs the poller from `../openshell` with `ON_WORK_HOOK=dispatcher/hook.sh`. The poller uses the environment key, which can claim any session queued to the worker environment. The poller and the first lines of `on-work.sh` hold that key, and no sandbox receives it.
3. **The hook admits or refuses.** `../openshell/on-work.sh` owns the sandbox lifecycle and the token handoff, while `dispatcher/hook.sh` decides. The hook looks up the profile in the operator's environment map, and its `admit` step briefly uses the session's own token to read the agent's id and version. It refuses a session that a stop covers and an agent that the profile does not admit. A session has one run at a time.
4. **The starting policy is proved.** The hook writes it only once `agentpolicy prepare` has proved it inside the signed ceiling.
5. **The live policy is proved.** Right after creation, `agentpolicy verify-sandbox` proves the policy that the OpenShell gateway reports for the sandbox.
6. **The worker gets its token.** The session token arrives over stdin and opens that session's routes for a short time. It never reaches files, arguments, environment variables or the stored sandbox definition.
7. **The sandbox is reused or restarted.** `verify-sandbox` runs again each time, and a reused sandbox that no longer fits is replaced.